**Two environment errors from `claude --cloud`**

Running `claude --cloud` starts a Claude Code cloud session from the terminal, and it can report two environment errors. "Could not create a cloud environment" means that automatic creation of the default environment failed. "No cloud environment available" means that the installed Claude Code CLI predates automatic creation. Both have the same fix: add an environment from the environment selector at claude.ai/code. If the organization has turned off personal environments, choose an organization-shared or self-hosted environment instead.